The iOS setup notes for the Zoom Meeting SDK React Native wrapper close with one piece of advice: "Confirm iOS deployment target and Podfile settings against your RN version." RN stands for React Native, so the check compares two parts of the iOS configuration, the deployment target and the Podfile settings, with the React Native version that the project uses. The notes are part of the partner-built Zoom plugin for Claude in the anthropics/knowledge-work-plugins repository, and they give no specific version numbers.